A septic contractor has a permit routine, and an insurance agency has to reconcile carrier commissions. Workflows this specific are ones that no catalog of ready-made skills can cover, according to a skill in Anthropic's Small Business plugin that cites both examples. Its answer is that the owners themselves can build what they need, which spares the plugin from shipping a workflow for every industry. That skill is `build-agent`.